Two data engineers work on the same remote analytics machine through Code sessions in Claude Desktop on 3P. Priya approved the warehouse query tool once. Jonas picks the same button every morning and is asked again the next day.

Their SSH clients can explain the gap. In Claude Desktop 20.10192.0 or later, choosing **Always allow** in a Code session on an SSH host, for a tool of a server in the organization's `managedMcpServers` list, is kept for later sessions on that host if the connection uses the device's OpenSSH client. Over the app's built-in SSH client, the approval lasts only for the session.

This rule excludes a built-in connector's write tools. Claude asks again if the administrator changes how the server's entry connects, such as its address. Nothing is kept when `mcpPersistentAlwaysAllowEnabled` is `false`.